Four links are open on Omar's screen: his Claude Code plugin's user guide, its code on GitHub, its bug tracker and his personal blog. As the developer advocate publishing the plugin, he has to decide which one is its main link.

The user guide is the right choice for the `homepage` field in `plugin.json`, the plugin's manifest. The plugin-dev manifest reference defines `homepage` as a URL string that should point to the plugin's documentation site, project homepage, detailed usage guide or installation instructions:

```json
{
  "homepage": "https://docs.example.com/plugins/my-plugin"
}
```

The other three links belong elsewhere, and the reference says `homepage` is not for them. Source code goes in the `repository` field. The issue tracker should be included in the documentation. A personal website goes in `author.url`, the optional URL inside the `author` object.